**Too much unread output after a non-budget stop**

A lot of unread output can get scripts paused even after the turn has stopped, in Claude Managed Agents (beta) with async tools. For stops other than the budget, the server ends those scripts on a subagent's thread. It also ends them on the primary thread after the stop at which a message ends scripts, an `exhausted` error from outside a model request. Otherwise, if no call waits on you, the primary thread holds at `running` and needs a message or an interrupt. Left alone for a few hours, it gets a `session.error` event and goes idle with `retries_exhausted`.